Stitching is the least loved part of a tabletop-game publisher's pipeline. Claude Opus 5 drafts whole campaign books, and because the synchronous Messages API caps output at 128K tokens, a script requests each book in pieces and glues them together. Nobody needs the result immediately.

The Message Batches API raises that ceiling. There, Claude Opus 5 supports up to 300k output tokens when the request carries this beta header:

```
output-300k-2026-03-24
```

The larger limit is in beta and applies to the Message Batches API; synchronous calls stay at 128K.

The same header gives up to 300k batch output tokens on Claude Opus 5.5, Claude Sonnet 5.5, Claude Sonnet 5, Claude Haiku 5.5, Claude Opus 4.8, Claude Opus 4.7, Claude Opus 4.6, and Claude Sonnet 4.6.